**"model not found" 404 errors on Agent Platform**

A "model not found" 404 in Claude Code on Google Cloud's Agent Platform (formerly Vertex AI) calls for two checks. Open Model Garden in the Google Cloud console and confirm that the model shows as Enabled. Next, verify that the location you specified offers the model: certain models exist only on `global` or on multi-region locations such as `eu` and `us`, and are absent from specific regions.